`--aws-region` and `--aws-workspace-id` are the Anthropic CLI flags for Claude Platform on AWS; the environment equivalents are `AWS_REGION` and `ANTHROPIC_AWS_WORKSPACE_ID`. They need `ant` 1.42.0 or later, and `ant apply` needs a newer version than that. Once they take effect, each command, including `ant apply`, is sent to the AWS gateway and SigV4-signed. The signing credentials are whatever the AWS default credential chain finds: `AWS_PROFILE`, SSO, environment keys or a role. `ant auth login` doesn't apply on this platform.